Running a Managed Agents deployment gives back a deployment run rather than the deployment itself. In the beta namespace of the Anthropic TypeScript SDK, the value has the type `BetaManagedAgentsDeploymentRun`, so code that expects a `BetaManagedAgentsDeployment` from this call has the wrong type. The request is a POST to `/v1/deployments/{deployment_id}/run`, and the method that makes it is `client.beta.deployments.run`.

```
// POST /v1/deployments/{deployment_id}/run
client.beta.deployments.run(deploymentID, { ...params })
```